**Q: Self-hosting is the exception for zero data retention in Claude Managed Agents. Does it open a HIPAA path for outcomes as well?**

No. The exception for self-hosted Managed Agents under Legacy ZDR applies to zero data retention, and HIPAA has no matching carve-out. Outcomes, the beta feature where an agent iterates on its work until a grader finds that a rubric is met, carry the HIPAA status "Not eligible." That status applies to all Managed Agents sub-features, so dropping the outcome and using another part of Managed Agents leaves you in the same position. Keep the two questions apart: ZDR has one exception, while HIPAA is simply "Not eligible." Any workload that requires HIPAA eligibility cannot rely on outcomes.